**I need to brief our leadership team. Where does Anthropic say Claude Cowork pays off, and does it give any sense of the time saved?**

For business leaders, Anthropic's deployment guide places the value of Claude Cowork in four areas: speed, quality, scale, and capacity for work that was not being done.

On speed, the guide makes two specific claims. Call prep that took thirty minutes of digging through CRM notes, email threads and call recordings takes two minutes. A first-pass contract review that blocked a deal for a week happens the same afternoon. The guide says this lets employees spend their time on work requiring judgment calls, strategy and cross-functional creativity.